Keeping existing Claude API request bodies, streaming, responses and the `anthropic-version` / `anthropic-beta` headers while going through Google Cloud points to one choice: Claude Models on Google Cloud (Anthropic managed). The URL changes, but those pieces remain the Claude API's. A service on Google Cloud whose endpoints, request format and features follow a separate design is the other offering, Claude on Vertex AI (Google managed). Its SDK client is named `AnthropicVertex`.